A graduate student, Lucía, uses Claude Code Action to review pull requests on her lab's simulation code. She would rather not have the action judge which of the line comments count as real feedback, and she is looking for a switch that turns that sorting step off.

By default, inline comments created with `mcp__github_inline_comment__create_inline_comment` but without `confirmed: true` are buffered and classified after the session ends: real review comments post, and test or probe comments are filtered. Setting `classify_inline_comments: 'false'` on the action disables this classification entirely.

```yaml
- uses: anthropics/claude-code-action@v1
  with:
    anthropic_api_key: ${{ secrets.ANTHROPIC_API_KEY }}
    classify_inline_comments: 'false'
```

Classification exists to keep subagent test comments from reaching pull requests, so Lucía gives up that filter when she adds the setting.